A gap of about 1 week is the conclusion in the sample output of Anthropic's inventory agent on the Claude API, and two rounds of reasoning lead to it. After the MUG-7 record arrives, `claude-opus-5-6` weighs stock of 140 against weekly sales of 45, arrives at roughly 3 weeks, and chooses to fetch supplier SUP-2. Once that record shows a lead time of 4 weeks, it compares the two periods. The data is made up and the wording only illustrates a run. Reasoning over one result to select the next tool call is interleaved thinking at work.